`ant auth print-credentials --profile admin --access-token` is the first thing to rerun when Claude Admin API requests made with an interactive `org:admin` token begin returning 401. These tokens are short-lived, and repeating the export refreshes the one held in the shell:

```bash
export ANTHROPIC_AUTH_TOKEN=$(ant auth print-credentials \
  --profile admin --access-token)
```

Should the 401 responses continue, run the same `ant auth login` command that you originally used, and then run the export once more.